Late in the afternoon before a launch, a marketer at Anthropic has a blog draft containing a partner's logo and a statistic she isn't sure about. As described in December 2025, she can check it herself first with the legal team's Marketing Material Self-Review Tool, a self-service tool pinned in Slack for go-to-market employees. She pastes in the content, and Claude analyzes it using a skill, a file containing the legal team's historical guidance and review framework. The tool identifies issues like publicity rights concerns, overstated claims and statistical accuracy problems, and flags them as low, medium or high risk. It suggests fixes before she submits anything. Once she has addressed them, she submits a ticket in the legal queue for the final pass.